Changing a complex codebase carries the risk of breaking features that already work, so developers value a model whose edits are precise. Many of them credit that precision to the Claude family that combines strong coding skill with quick text generation, which is Claude Sonnet. The same family also suits most practical applications through its balance of intelligence, speed and cost.